Workspace Developer, Workspace Limited Developer, and Workspace Admin are the workspace roles that can create two kinds of Claude Developer API key in their workspace: a personal key scoped to that one workspace, and a legacy workspace key. Organization admins qualify everywhere, since they have the Workspace Admin role in every workspace. Organization developers who are members of a workspace can also create personal keys scoped to it.